To predict what its Go client would do after a failure, a ski-resort chatbot team built a lookup table from HTTP status to "retried" or "not retried". The table is occasionally wrong, in both directions.

It lacks one input. For most methods of the Anthropic Go SDK, such as `client.Messages.New()`, a Claude API response may carry an `x-should-retry` header set to `true` or `false`, and the SDK follows that header instead of the status. A 5xx response with `false` isn't retried, while `true` leads to a retry regardless of the status. The usual statuses (408, 409, 429 and 5xx) decide only when the header is absent.

Some create methods, such as `client.Beta.Agents.New()`, are stricter. They retry only on a 429 or a failure to connect, and return other errors without a retry even when `x-should-retry: true` is present.